The pagination and rate-limit step of the Zoom plugin's REST API runbook (Anthropic's knowledge-work-plugins repository) asks integrations to handle `next_page_token` where applicable and to retry with backoff on HTTP 429 and transient 5xx responses. Its minimal retry policy has three parts: use exponential backoff with jitter on a 429 or 5xx, respect retry headers when Zoom provides them, and put high-volume endpoints behind queue or batch workers.